**Q: I'm new to the Anthropic Python SDK. How do I print Claude's reply as it arrives instead of waiting for the whole thing?**

Use `client.messages.stream()`. It returns a `MessageStreamManager`, a context manager that yields a `MessageStream`. That stream object is iterable, emits events and accumulates messages as data comes in. To print the text piece by piece, loop over its `text_stream`:

```python
from anthropic import AsyncAnthropic

client = AsyncAnthropic()

async with client.messages.stream(
    max_tokens=1024,
    messages=[{"role": "user", "content": "Say hello there!"}],
    model="claude-sonnet-5-6",
) as stream:
    async for text in stream.text_stream:
        print(text, end="", flush=True)
    print()
```

If your program isn't asynchronous, the synchronous client offers the same interface without `async/await`, so you write plain `with` and `for`.